Where `ValueError` is raised with eager input streaming

`ValueError` in the Claude API's Python SDK, for tools that set `eager_input_streaming: True`, is raised only for tool-input JSON that the SDK cannot parse at all. It comes from the stream iterator. The guard therefore wraps the stream, and a `try` around only the final-message read is in the wrong place.

```python
try:
    with client.messages.stream(
        model="claude-opus-5-6", max_tokens=64000, tools=tools, messages=messages
    ) as stream:
        for event in stream:
            print(event.type)
        response = stream.get_final_message()
except ValueError:
    ...  # re-issue the turn, with a bounded number of retries
```